**I assumed IT handles everything for Claude for Government, so I was about to open a ticket about my usage allowance. Is that the right place?**

Send that one to your organization's owner. Claude for Government questions split between two contacts: the organization's owner handles your access and your usage allowance, and your IT help desk handles the app. A question about your allowance or what you have access to belongs with the owner, while a problem with Claude Desktop belongs with the help desk, which may ask you for a diagnostic report. Before you reach out, the **Usage** tab in the web portal's account pages shows how much allowance you have used and when it next resets.